**Someone told me the Razorpay plugin for Claude has five separate tools just for QR codes. Is that accurate?**

That count is right. The Razorpay listing in the Claude marketplace shows five QR code tools: `fetch_qr_code`, `fetch_all_qr_codes`, `fetch_qr_codes_by_customer_id`, `fetch_qr_codes_by_payment_id` and `fetch_payments_for_qr_code`. Two of the names refer to looking up QR codes by an ID, either a customer ID or a payment ID. The last name runs in the other direction and refers to payments for a QR code. Tracking QR code transactions is one of the tasks the listing says merchants can do through the plugin.